**One refusal from the terminal**

Tomás, a system administrator at a small game studio, has a single request for a larger spending cap to turn down. He would like to do it from his shell without writing a program.

One curl command to Deny Spend Limit Increase Request, an endpoint in the Claude API's beta organization API, does the job. He stores the pending request's ID in `SPEND_LIMIT_INCREASE_REQUEST_ID` and his key in `ANTHROPIC_API_KEY`, then runs:

```bash
curl https://api.anthropic.com/v1/organizations/spend_limit_increase_requests/$SPEND_LIMIT_INCREASE_REQUEST_ID/deny \
    -H 'Content-Type: application/json' \
    -H 'anthropic-version: 2026-10-21' \
    -H "Authorization: Bearer $ANTHROPIC_API_KEY" \
    -d '{}'
```

The key travels as a bearer token in the `Authorization` header, and the body is an empty JSON object. The `anthropic-version` header is optional for this endpoint. With the empty body, Anthropic emails the requester about the denial.